**Claude Fable 5.1: behaviors to watch for**

Claude Fable 5.1 has several tendencies that prompting can address:

- Agent loops: one tool call per turn, and a lead agent that idles while subagents run.
- Writing: long, dense prose, chat replies with less structure than the content needs, and summaries that reuse retrieved wording without marking a quotation.
- Completion: turns that end early or ask permission for work already requested.
- Context: client-side compaction summaries that lose constraints, decisions, or exact details.
- Code: unrequested fixes or extensions, extra committed test files, and whole-file rewrites for small changes.
- Vision: missed detail in charts and dense images.